`archived_at` is a field of `BetaTunnelCertificate`, the object for a CA certificate attached to a tunnel in the Claude API's Tunnels API (research preview). It is either a string or null. As a string, it is an RFC 3339 datetime stating when the certificate was archived. A null value means that the certificate is still in the trusted set.